Some prompts sit on the line between a direct answer and a computed one, such as a short percentage calculation whose result you want checked. To have `claude-opus-5-6` settle it with code, say so in the user message and include the sandbox tool in the Claude API request. In the Anthropic Python SDK, the relevant arguments look like this:

```python
messages=[{"role": "user", "content": "What is 17.5% of 2,480? Run code to verify this."}],
tools=[{"type": "code_execution_20250825", "name": "code_execution"}],
```

Claude treats explicit wording such as "run," "compute" or "execute" as a reason to call the code execution tool.